**The `web_search_tool_result` block**

`web_search_tool_result` is a block that appears in a Messages API response when Claude uses the web search tool. Each search adds one such block. It holds the list of results that the search returned, and every result in the list has a `title` and a `url`. Reading these blocks shows the developer which pages each search turned up.